Mei, a backend developer, notices that her company's rule-generating program sometimes takes too long when Claude Code launches. She tries adding a longer wait time to her personal `~/.claude/settings.json` and to the project's `.claude/settings.json`, but neither is a place for that key.

The program is Claude Code's policy helper, an executable that computes managed settings. Its three fields, `policyHelper.path`, `policyHelper.timeoutMs` and `policyHelper.refreshIntervalMs`, all have Managed scope, meaning they belong in what the organization deploys. Claude Code reads them wherever it reads `policyHelper` itself: the macOS plist, the Windows HKLM registry, or the managed settings file.

Mei's route is to ask whoever deploys her organization's managed settings to change `timeoutMs` in the source that already defines `policyHelper`. The executable's location and the refresh interval are edited in that same source.